Under the Zoom OAuth scope `phone:read` ("View your phone information"), the partner-built Zoom plugin's Classic OAuth Scopes reference lists a set of profile and configuration APIs. They are Get a user's profile, Get a user's profile settings, Get device line keys information, Get line key position and settings information, List audio items, Get an audio item, List an extension's inbound block rules and List users' phone numbers for a customized outbound caller ID. The plugin is part of Anthropic's knowledge-work-plugins GitHub repository.